**Core session endpoints of the Zoom Video SDK API**

`/videosdk/sessions` is the collection path for sessions in the Zoom Video SDK API: GET lists sessions and POST creates one. With `{sessionId}` appended, GET returns session details and DELETE deletes the session. Two subpaths act on a given session, `status` through PUT and `events` (in-session event controls) through PATCH.

```
GET    /videosdk/sessions
POST   /videosdk/sessions
GET    /videosdk/sessions/{sessionId}
DELETE /videosdk/sessions/{sessionId}
PUT    /videosdk/sessions/{sessionId}/status
PATCH  /videosdk/sessions/{sessionId}/events
```